Feature compatibility for async tools on the Claude Messages API falls into two levels. Async tools, which let an application answer a slow custom tool call with `status: "running"` and send the result later on Claude Opus 4.8 and newer models, aren't available at all with batch processing or with compaction on demand. Five other features can be combined with them only within limits:

- the `thread` field
- server tools
- the MCP connector
- programmatic tool calling
- server-side fallback